**A Claude Tag value from the same channel in another Grid workspace**

Within a Slack Enterprise Grid, a shared channel has a single Slack channel identifier no matter which workspace sees it. A Claude Tag setting can come from that channel's setup under a different workspace of the Grid. The beta Claude API shows this in `sources` with an entry whose `slack` field gives Slack's identifiers for the channel under the other workspace. That entry is a `BetaClaudeTagSlackGridChannelSettingSource`, marked `type: "slack_grid_channel"`.